A QA analyst has seen issue searches return reports that share a few keywords with a bug but describe something unrelated. She asks what keeps such matches from being posted on a reporter's issue as duplicates.

In the anthropics/claude-code repository, the dedupe command (`.claude/commands/dedupe.md`) places a filtering step between the search and the comment. In step four, Claude feeds the earlier results into another agent, whose task is to filter out false positives. The command defines these as issues "that are likely not actually duplicates of the original issue."

The step also carries a stopping condition. If there are no duplicates remaining after the filter, Claude is told not to proceed, so it does not reach the final step, where the comment script posts duplicates. Only when at least one candidate survives does the command go on to posting.